HIPAA readiness changes two things about local session data in the Compliance API. Local sessions are those that users run on their own machines or in Claude add-ins while signed in with a Claude Enterprise account. For an organization that has HIPAA readiness enabled, the data comes from two products only, Cowork and Claude Code, and the storage period is 30 days.